**Q: How does the clause analysis in Anthropic's review-contract skill proceed? Steps, please.**

The review-contract skill in the Legal Productivity Plugin (anthropics/knowledge-work-plugins) sets out five steps for its clause-by-clause analysis:

1. Identify the contract type, such as a SaaS agreement or a license.
2. Determine the user's side, such as vendor or customer.
3. Read the entire contract before flagging issues.
4. Analyze each material clause against the playbook position, meaning the stance recorded in the organization's negotiation playbook.
5. Consider the contract holistically, asking whether the overall risk allocation and commercial terms are balanced.

These five steps make up the review process in Step 4 of the skill's workflow, which follows accepting the contract, gathering context and loading the playbook.